Usage and cost reports reach Claude organizations through two APIs with different audiences. The Usage and Cost Analytics API works for Claude Console (Claude Platform) organizations and for Claude Enterprise (claude.ai) organizations alike. The Claude Enterprise Analytics API is an additional option on the Enterprise side, so an Enterprise organization can choose between two sources while a Console organization relies on the first.